A desktop support technician has a queue of laptops to reimage this month, and one machine is being passed from a departing intern to a new designer. Her checklist covers documents and bookmarks but says nothing about the AI assistant that staff use in Office.

She needs to add a step for Claude for M365. The add-in keeps chat history, uploaded skills, connector registrations, and sign-in credentials on the device itself, in the browser storage of the webview that Office provides. A device that is rebuilt, reimaged, has its profile wiped, or is handed to someone else loses that data unless it is exported first.

The order matters because Anthropic does not back up this data and nothing syncs between devices, apart from a skill saved to the user's Claude account. The export has to happen before the wipe or handover.